Reviewing a Kubernetes setup for a code-review bot, an engineer notices that the address registered with Anthropic is cluster-internal. She starts drafting a firewall request, assuming Anthropic will need to call it.

No request is needed if the federation issuer uses `inline` mode. In Workload Identity Federation (WIF) on Claude Platform, a federation issuer records who signs the workload's JSON Web Tokens, and `inline` means that the JWKS keys are pasted into that record. Anthropic then only compares `issuer_url` against the token's `iss` claim and never attempts to reach the URL. An internal value such as `https://kubernetes.default.svc.cluster.local` works that way.

If the team's cluster had a publicly reachable issuer, the setting to use instead would be `discovery`:

```json
"jwks": {"type": "discovery"}
```